An accounting firm mirrors staff conversations from Claude for Microsoft 365 into a review portal. A tester deletes a chat in the Excel add-in, waits for the portal to mark it removed, and sees nothing change. The developer searches the responses for a deletion timestamp without success.

No such signal exists. The portal draws on the Compliance API's local session endpoints for Claude Enterprise organizations. For Claude for Microsoft 365, and equally for the Claude add-ins for Google Docs, Google Sheets, and Google Slides, deleting a conversation is an action on the client alone, and the API does not reflect it. Local session objects have no `deleted_at` field.

The tester's session will keep appearing in `GET /v1/compliance/apps/sessions/local` until retention removes it. The developer should drop the "deleted by user" indicator, because these endpoints cannot supply it, and avoid reading a listed session as proof that the user still has the chat.